**`service.name` values in the Claude Desktop on 3P export**

`service.name` labels each stream of logs and metrics that Claude Desktop on third-party (3P) exports to your OpenTelemetry collector. It takes four values:

- `cowork` covers chats and tasks.
- `claude-code-desktop` covers Code sessions, unless `otlpResourceAttributes` sets another `service.name`.
- `claude-desktop` covers the desktop application's own events.
- `claude-code`, or the `service.name` that you set, covers signed-in terminals. This stream applies if you manage Claude Code in the terminal from the Enterprise Admin Console.